Owen's tracing gateway needs five short headers on each delivery of Claude spans. He wants to change one of them and assumes that such small values come nowhere near any size cap.

The Claude API counts differently. With the beta Update a Telemetry Destination endpoint (`POST /v1/organizations/telemetry_destinations/{destination_id}`), the resulting header set must stay within the same limits as on create. When the request sets a value, each stored value it doesn't set counts as 4,096 bytes toward the 16,384-byte limit, because its real length can't be read. Owen's four untouched headers would use all 16,384 bytes.

To change one header on a destination with four or more others, he resends the others' values, along with the required `endpoint_url`:

```json
{
  "endpoint_url": "https://gateway.example.com",
  "headers": {
    "x-token": "NEW_TOKEN",
    "x-team": "search",
    "x-env": "prod",
    "x-region": "east",
    "x-tier": "gold"
  }
}
```